A granted scope is required on every `client_credentials` request that an Okta service app sends, because Okta rejects requests that lack one. For Workload Identity Federation with the Claude API, the custom authorization server therefore needs at least one scope that the service app is able to request. `anthropic.access` is an example name, sent in the token request like this:

```python
"grant_type": "client_credentials",
"scope": "anthropic.access",
```